Where changing content lives determines how to repair it. A Claude API harness on Claude Mythos 5.1, a preserved-thinking model, loses reasoning whenever it overwrites something already sent. A pinned document refreshed each turn keeps causing drops, so count them before choosing a response; that is Tier 3. State at the tail of the conversation can be added as fresh turns instead of overwritten, placing it in Tier 2. A system prompt rebuilt with today's date, a counter or live state is accidental and simply removed, which is Tier 1.